**Timeline: four ways one accepted risk could end**

The Security posture page in claude.ai Organization settings rates an organization's controls (recommended settings) and lets a person record an attestation, a statement of how the organization stands on a control. This timeline follows one attestation on `sso_enabled`, an automatic control whose result normally comes from comparing its current value with the recommended value.

On day 0 the check is failing, and an administrator attests Accepted risk (`accepted_risk`) with the default end date, 90 days after the save. The control counts as Passed while that attestation is in effect, and the Compliance API Activity Feed records an activity for the save. Four endings are possible from here.

1. On day 12, someone clears or changes the attestation. It ends, and the feed records that action.
2. On day 30, the control's current value changes. On automatic and information-only controls, that change ends the attestation.
3. On day 45, the check starts to pass. For an accepted risk, this ends the attestation on some automatic controls, not on all of them.
4. On day 90, the end date in `review_date` arrives and the attestation stops being in effect.

Endings 2 to 4 are automatic, and the Activity Feed records an activity for an automatic ending only sometimes. A consumer reading the feed with `read:compliance_activities` or `read:org_audit` may therefore see nothing on those days.

Once no attestation is in effect, an automatic control is rated by its check again. If the check still fails on day 90, the result becomes `failed`. A manual control such as `oauth_conditional_access`, which depends on a person because Anthropic cannot read the setting, would be rated Not attested (`not_attested`) instead.